**From 4.6 to 5.6: which Opus releases work with advisor requests?**

Three 4.x releases and three 5.x releases make up the answer on Claude Models on Google Cloud (Anthropic managed). The 4.x group is Claude Opus 4.6, Claude Opus 4.7 and Claude Opus 4.8. The 5.x group is Claude Opus 5, Claude Opus 5.5 and Claude Opus 5.6. These are the Opus models listed on that platform for the Messages API feature, currently in beta, that lets an executor model ask a higher-intelligence model for a plan: the advisor tool.